**When exactly does `claude_insights_report_attribution_viewed` fire? Only when someone opens the version with identified members?**

Opening it is one trigger, but the Compliance API (`GET /v1/compliance/activities`) records this activity in three situations. The first is when a Smart Report is viewed or downloaded with its usage findings attributed to individual, identified members of the organization. The second is when one of the sessions that the report lists is inspected from that attributed rendering. The third is when an organization admin is shown which members one of the report's recommendations suggests. The attributed rendering differs from the default Smart Report rendering, which identifies no member. Each event names the report in `report_id`, for example "insr_01HX...".